An operations lead at a law firm is counting how many raises to Claude spending caps went through on their own last quarter and how many were settled some other way. She also wonders how a raise that an admin granted in claude.ai gets labeled.

The Claude API records this in a spend limit increase request's resolution, which has two kinds. It is `auto_approval` when the request was approved automatically under the organization's auto-approval setting. It is `decision` for every other resolution, namely an approve or deny call to the API, an admin's action in claude.ai, or an action by Anthropic.

The admin's grant in claude.ai therefore counts as `decision`. That label alone doesn't mean someone at her firm acted, since it also covers actions by Anthropic, and it doesn't mean approval, since denials fall under it too.